**Waiting longer when a gateway sends only keep-alive pings**

Some gateways keep a streaming response open with keep-alive pings while the upstream model produces nothing. In a third-party (3P) deployment of Claude Desktop, Code, Chat and Cowork sessions wait 300 extra seconds for output in that state by default, and an administrator can raise the wait to as much as 1800 seconds. The option applies to the gateway provider alone. Its key is `inferenceStreamIdleTimeoutSec`, introduced with v1.44121.1 on 2026-09-02.